A contract estimator has a customer's STEP file, no drawing and no Fusion connection, and she wonders what can still be done.

Path C1 of the rfq-to-quote skill, in the Claude for Manufacturing plugin, gives an ordered fallback for a failed import or missing Fusion. The first is "C1: STEP read without CAD (unverified)." A STEP file is text, so Claude reads the product name, the units and, where the file gives them, the overall extents and cylindrical faces' radii. Each value cites the file and entity number, every row is labelled unverified, and a value the text does not yield is not estimated:

```
origin: customer_step
cad_backend: none
document_integrity: not_applicable
```

Failing that, the estimator reads the STEP in any viewer she has and enters features by hand (`origin: hand_entered`). The last option is skipping step 7, the modelling step, labelled as skipped.